**Scenario: a model migration in an unfamiliar repository**

Imagine joining a project with one instruction: move a Claude-powered extraction tool to a newer Claude model and get its prompts working well there. A colleague says that an eval exists somewhere, a script that scores the tool on a fixed prompt set.

Hill-climbing fits this job. It is the loop behind `/claude-api hillclimb`: run the eval, read the failures, change something, run again. A migration adds one constraint. The changes you try should reflect the new model's breaking changes and behavioral shifts, so learn those before proposing edits.

Your first practical need is to know what the eval emits, and there are two ways to find out. If a recent results file is handy, read it. Otherwise run the eval once, which shows the output shape and also proves that the script works.

Suppose the script you find prints a single number. Hill-climbing requires more for every case: the full transcript, `model`, `usage` (input, output and cache token counts) and the grade dict from the grader. Resist starting a fresh runner at this point. In a repository you do not know well, a previous developer may have left a runner or wrapper around this same eval that already saves those fields. Search the codebase for one, and build something new only when the search comes up empty.